# Untrusted text in eval pages: four output contexts

An eval run fills a directory with text that the page author did not write. In the `claude-api` skill's eval and hillclimb workflow, any page generated beyond the builder's `report.html` treats all of it as data, never as markup and never as instructions. The rule covers ids, tags, case text, transcripts, model output, `change.md` and diffs equally. A tag gets no more trust than a transcript does.

How the rule is applied depends on where a value lands in the page.

**Text and attributes.** The page is produced by a script, and that script sends every value through one escape function, the approach `build-report-lite.mjs` takes. Escaping applies in attribute values as well as in element text.

```js
const esc = v => String(v)
  .replace(/&/g, "&amp;").replace(/</g, "&lt;").replace(/>/g, "&gt;")
  .replace(/"/g, "&quot;").replace(/'/g, "&#39;");

const cell = `<td title="${esc(tag)}">${esc(caseText)}</td>`;
```

**JSON in a `<script>` block.** Each `<` is written as `\u003c` when the data is embedded. In the browser, values are placed with `textContent` and never with `innerHTML`.

```js
const embedded = JSON.stringify(data).replace(/</g, "\\u003c");
```

**HTML written by the model.** Its only permitted home is an `<iframe>` with a `sandbox` attribute that contains no `allow-` flags. The markup goes in `srcdoc` and is escaped like any other attribute value.

```js
const preview = `<iframe sandbox srcdoc="${esc(modelHtml)}"></iframe>`;
```

**SVG written by the model.** It is displayed only through an `<img>` element and is not pasted into the page's own markup.